Lena is new to selling commercial insurance and doubts that she will remember which command to type for each task. Tomorrow she meets a company she barely knows, and a rival firm is bidding too.

Besides its slash commands, the Sales plugin in the Claude marketplace includes skills, which activate automatically when relevant. There are five:

- account research, for company intel and key contacts
- call prep, with suggested agendas and discovery questions
- daily briefings, with pipeline alerts
- research-first outreach drafting
- competitive intelligence, with differentiation matrices and sales talk tracks

Lena's situation touches three of them. Account research covers the unfamiliar company and who matters there, call prep supplies an agenda and questions to ask, and competitive intelligence addresses how her offer differs from the rival's. She does not have to call these skills by a command.